A screen share during a team call briefly showed the `.env` file for a board-game shop's restocking agent. In it was `ANTHROPIC_ENVIRONMENT_KEY`, the environment service key that a self-hosted worker for Claude Managed Agents (beta) uses to poll its environment's work queue and submit results back to sessions. Nobody knows whether anyone copied it.

Suspected exposure is reason enough to rotate the key immediately. Anthropic can detect anomalous usage patterns but cannot know that a key was compromised, so storage and rotation are the developer's tasks. The team revokes the key and generates a replacement. Revocation is validated on every request, so it takes effect on the worker's next call.

The replacement goes into a secrets manager. Environment files and sandbox images are both the wrong place for this key.